**Question.** Two custom Skills, both uploaded in Claude Cowork today. One has a caution notice, the other is still being scanned. Which can my team use right now?

**Answer.** Only the one with the caution notice. When a Claude Enterprise organization has Skill content scanning turned on (the **Plugin security scanning** setting, covering claude.ai and Claude Cowork), the scan's state decides whether a custom Agent Skill is usable:

- **Failed:** the Skill is blocked from use.
- **Not yet completed:** the Skill is also blocked from use.
- **Passed with a warning:** the Skill stays usable behind a caution notice.

Your pending Skill is therefore unavailable while its scan is unfinished. If it ends up failing, some failed Skills can be allowed by an organization owner or by a member whose custom role can manage **Libraries**.